Once a state Medicaid index page is open in Chrome, the relevant policy and billing-guideline documents still have to be picked out. Per-specialty PDFs count, and so do documents labeled "Provider Handbook", "Clinical Coverage", "Coverage Policy", "Billing Guidelines", "Policy Guidelines" or "Provider Manual". Claude gets this list of cues from `state-policy/CRAWL.md`, the loop instructions for the state policy crawl in the fraud-detection skill of Anthropic's healthcare plugin.